Bidding closes at a fixed time on an online auction site, often in the middle of a buyer's chat with its assistant. At that moment, the developer's code leaves the bidding tool out of the next request. Claude Sonnet 5.6 sometimes tries to place bids anyway.

Dropping a tool from the request mid-conversation counts as an edit to earlier turns, and such edits return errors by default on Claude Sonnet 5.6. Even when no error comes back, the model might keep calling the tool.

Remove the tool with a `tool_removal` block instead. That block is in beta, as is changing tools partway through a conversation. Claude Sonnet 5.6 also lets you add system messages partway through a conversation, so the developer can add one stating that the auction has ended.